How often Claude catches a threat that human analysts would have missed, and how often the reverse happens, was still an open measurement problem when Anthropic wrote about its internal security tooling. Speed had proved easier to put a number on than accuracy. Meanwhile, Anthropic's Detection Platform Engineering team reviewed the alert verdicts, called dispositions, and kept track of disagreements while the feedback loops were under construction. The platform being evaluated was CLUE, which stands for Claude Looks Up Evidence.